Membership in Claude Tag's organizations with restricted changes extends to any organization that stores its data outside the US. For these organizations, adding a repository to a Bundle isn't possible. A Bundle grants Claude access to GitHub repositories wherever it is attached in Slack, using a write access list and a read-only list. Data storage outside the US is one case that the category includes. The lists are managed from code with the Claude Tag API, a beta limited to Claude Enterprise organizations.